An "Approve all" button in a social-media scheduling tool lets an editor clear five pending agent actions with one click. The client packs the five approvals into a single request. Against the team's self-hosted Claude Managed Agents server, that request returns a `400` error.

Each approval is a `user.tool_confirmation` event, and a self-hosted server requires every such event to travel in its own request. The server returns `400` when a confirmation is sent together with any of these:

- another confirmation
- a message
- a tool result

The button can stay, provided that the client loops over the approvals and sends five requests. If the editor adds a comment, that message goes in a separate request too. Sessions with async tools are the exception, because this limit doesn't apply to them.